**I'm new to security work. Why is a list of our internet-facing systems treated as such a big deal?**

Two principles explain it. In "Preparing your security program for AI-accelerated offense," Anthropic bases its advice to "Reduce and inventory what you expose" on the ideas that you cannot defend systems you don't know about, and that a smaller exposed surface leaves less to attack. It recommends a current inventory of every internet-facing host, service and API endpoint. Attackers can run automated reconnaissance, so your inventory should be at least as accurate as theirs. Anthropic also says to include these systems in your pentests (penetration tests) and red-teaming, the exercises that simulate an attack.